Several tool calls can be pending at once in a Claude Managed Agents session, and an event sent back to the session can fail on the way. A Python client that answers those calls concurrently and resends failed events gets both behaviors from the reference custom tool loop. That loop is async and uses `AsyncAnthropic` from the `anthropic` SDK; the simple synchronous streaming loop, by contrast, stops on a failed send.

```python
from anthropic import APIError, AsyncAnthropic

sessions = AsyncAnthropic(max_retries=10).beta.sessions
```